**Q: So PR Steward said it would fix my failing test, and I've been refreshing the page, but no commit has landed. Is it stuck?**

Not necessarily. PR Steward, the Claude agent that attempts to fix failing checks on GitHub pull requests you open, can hold a fix back for a while before pushing it. One reason it might do so is that other checks are still running.

When PR Steward waits, it tells you in a comment, so read its latest comments on the pull request. On github.com they come from `claude[bot]`. Once it pushes, a commit by `Claude <noreply@anthropic.com>` appears on your branch, and a progress comment explains what changed and how to undo it.